# Lab exercise: agents, sessions and versions over raw HTTP

In this lab you call the Claude Managed Agents endpoints directly. The feature is in beta, so raw HTTP requests send `anthropic-beta: managed-agents-2026-04-01`; the SDKs add that header for you on agent and session calls. An *agent* is a persisted, versioned configuration, and a *session* is one run that references it.

**Step 1. Create the agent, once.** Send `POST /v1/agents` with `model`, `system` and any `tools`, `mcp_servers` or `skills`. This step has to come first, because every session refers to a `/v1/agents` object that already exists. Write down two values from the response: `agent.id` and `agent.version`.

**Step 2. Start a session with the shorthand.** Send `POST /v1/sessions` with the ID as a plain string in the `agent` field:

```
agent: "agent_abc123"
```

The string form resolves to the latest version of the agent. Repeat this step for each run; step 1 is not repeated.

**Step 3. Start a session with the object form.** Fill in both values from step 1:

```
agent: {type: "agent", id, version}
```

Here the version is named explicitly.

**Step 4. Update the agent.** Change the system prompt with `POST /v1/agents/{id}`, then repeat steps 2 and 3 unchanged.

**What to observe.** The new session from step 2 uses the updated prompt, since new sessions get the latest version by default. The new session from step 3 still uses the original prompt, because it is pinned to the version you recorded.

**Question to answer.** Your service must keep starting sessions on the original configuration after a colleague updates the agent. Which form does it need, and which stored value makes that possible? It needs the object form, and that form requires the `agent.version` saved in step 1.